How much should one attempt at a structured-output reasoning task be allowed to consume? On Claude Sonnet 5.5 the answer has a floor and a ceiling. The floor is room for the thinking and for the JSON that follows it. The ceiling is the amount you are prepared to pay for a single try, which matters because the model, at `low` or `medium` effort, now and then keeps thinking until nothing is left. The Claude API parameter that sets this bound is `max_tokens`.